**Someone on my team insists Anthropic already pulled Claude Fable 5.1. True?**

No. Claude Fable 5.1 remains available, and you can keep calling it with the ID `claude-fable-5-1`. Its lifecycle status reads "Active (legacy)": the model still serves requests, but it is no longer the current member of the Fable line. That position belongs to Claude Fable 5.2. Claude Fable 5.1 was released on September 1, 2026, and Anthropic now suggests that its users consider migrating to Claude Fable 5.2. Anthropic publishes a migration guide that covers what changes when you move from Claude Fable 5.1 to Claude Fable 5.2, which is the place to start if your team decides to switch.